**Q: Rule of thumb wanted: when should a Claude tool be spelled out inside a system message, and when should it just sit in `tools`?**

Ask whether you have the definition when you send the first Messages API request. If you do, it belongs in the `tools` array. To hold it back from the model for a while, declare it with `defer_loading: true`, then surface it with a `tool_addition` block in a later `role: "system"` message that refers to it by name:

```json
{
  "role": "system",
  "content": [
    {
      "type": "tool_addition",
      "tool": {"type": "tool_reference", "name": "export_report"}
    }
  ]
}
```

Defining by value, where the `tool_addition` block carries a complete `tool_definition`, is meant for two cases: the tool was unknown at the first request, or its definition changes later. By-value definitions are in beta, need the `inline-tools-2026-09-15` header, and work on models that support mid-conversation system messages, such as `claude-opus-5-6`.